The owner of a small bakery has one formula for monthly costs and another for monthly revenue, both depending on the number of loaves sold. He wants to see them together to find where they meet. He also has a profit formula that depends on two quantities, and a flat line cannot show it.

The Graphing Calculator plugin in the Claude marketplace covers both cases. Its listing states that several formulas can share one graph, so the cost and revenue formulas can be drawn together. Because the plugin calculates and marks crossings, the point where the two curves meet appears on the graph.

For the profit formula, the listing says that a formula in x and y can be drawn as a surface in 3D. The baker writes his two quantities as x and y and types the formula to get that surface.